`metadata` is a read-only Map of String on each memory store returned by the `anthropic_beta_memory_stores` data source in the Anthropic Terraform provider. It holds key-value pairs for your own use, such as the end user that the store belongs to. A store has at most 16 pairs. Keys are 1 to 64 characters long, and values are at most 512 characters. You can't filter lists by metadata.

```hcl
data "anthropic_beta_memory_stores" "all" {}

output "store_metadata" {
  value = data.anthropic_beta_memory_stores.all.items[*].metadata
}
```